**Q: Where do the tokens and certificates live in Kubernetes for a Helm-deployed MCP tunnel in Claude Enterprise? I remember there being just one Secret.**

There can be five. `mcp-tunnel` is the one that setup writes, and the others are Secrets that you create for a token, a certificate authority (CA), or a certificate:

| Secret | Contents |
| --- | --- |
| `mcp-tunnel` | CA and server certificate, stored by setup |
| `tunnel-connect` | Connect token |
| `tunnel-setup` | Setup token |
| `tunnel-ca` | Your own CA |
| `tunnel-tls` | Your own server certificate |

Don't rely on the names alone, because a name changes when you replace a connect token or your own CA. When you're deleting credentials after a compromise, list what's really there with `kubectl -n mcp-tunnel get secrets`.